How trace context reaches the Claude API from a Go program depends on what sends the request. If the Anthropic SDK sends it, the program registers an OpenTelemetry propagator and the SDK adds the `traceparent` header:

```go
otel.SetTextMapPropagator(propagation.TraceContext{})
```

If raw HTTP or some other client sends it, the program injects the active span's trace context into the headers itself:

```go
propagation.TraceContext{}.Inject(ctx, propagation.HeaderCarrier(req.Header))
```

Both paths rest on the same type, `propagation.TraceContext{}`.